**Q: My Claude Managed Agents session has several agents running and one has gone off track. Can I stop just that one, or is it all or nothing?**

You can target it. Send a `user.interrupt` event through the beta Send Events endpoint of the Claude API (`POST /v1/sessions/{session_id}/events`). An interrupt pauses agent execution and returns control to the user. Include the optional `session_thread_id` and only the thread you name is interrupted:

```json
{
  "events": [
    { "type": "user.interrupt", "session_thread_id": "<thread id>" }
  ]
}
```

Be careful about omitting the field. Without `session_thread_id`, a multiagent session has every non-archived thread interrupted. In a single-agent session, the same bare interrupt affects the primary thread alone.